A startup founder building a coaching app in TypeScript learns that Zoom's published API description files are years out of date. He asks what Zoom would have him use to call the API instead.

The answer in the partner-built Zoom plugin's OpenAPI reference (anthropics/knowledge-work-plugins) is Zoom Rivet. The reference says that, instead of the outdated OpenAPI specs, Zoom recommends Rivet, which is Zoom's official API client library. The reasoning is laid out in a comparison: the specs are deprecated since 2018 and describe about 103 endpoints, while Rivet is listed as actively maintained and covering the full API. Installation is one npm command:

```bash
npm install @zoom/rivet
```

After that, the reference's example imports the package with `import Zoom from '@zoom/rivet'`. It links the library's code at github.com/zoom/rivet-javascript.